An operations team built an agent that tidies up cloud servers, and some of its tool calls need approval first. During a trial, a cleanup command ran the moment the agent issued it, before anyone had approved it. Their worker, the process that executes the agent's tool calls, was written months ago with the official SDK and talks to a self-hosted Claude Managed Agents server.

The SDK version explains the symptom. A worker built on an earlier version of the SDK runs every tool call as soon as it arrives. The worker in the latest version waits for approval before running a call that needs it, and it never runs a call that a policy denies.

The fix is to rebuild the SDK worker on the latest SDK version before running it in production against the self-hosted server.